# Code review: a Claude Desktop JSON configuration for cost estimates and export

An administrator submitted this file for a fleet running Claude Desktop v1.37937.0 (2026-08-25). The goals were to show estimated cost, add organization instructions and let users move their history to new laptops.

```json
{
  "models": {
    "pricing": {
      "enabled": true,
      "multiplier": "0.9",
      "models": [
        {
          "name": "<string>",
          "inputPerMtok": "<number>",
          "outputPerMtok": "<number>",
          "cacheReadPerMtok": "<number>",
          "cacheWritePerMtok": "<number>"
        }
      ]
    }
  },
  "claudeAiImport": { "exportEnabled": true },
  "organizationInstructions": "Use British spelling."
}
```

**Pricing block.** The nesting matches that release. `enabled`, `multiplier` and `models` under `models.pricing` correspond to the MDM (plist or registry) keys `inferenceModelPricingEnabled` (boolean), `inferenceModelPricingMultiplier` (number) and `inferenceModelPricing` (array of objects). The multiplier is quoted here, though, and its type is number, so write `0.9`. Before merging, replace the four rate placeholders with unquoted numbers and give `name` a string.

**Export.** As written, this line does nothing. `claudeAiImport.exportEnabled`, a boolean added in v1.32352.0 (2026-08-17) with a default of `false`, takes effect only when `claudeAiImport.enabled` is `true`. With both set, users can go to Settings > Import & export and save the computer's chats, Cowork tasks and Code sessions as a zip that another install can import.

**Organization instructions.** In JSON this string belongs under `workspace`, not at the top level. The other `workspace` key from v1.37937.0, the boolean `skipWebFetchPreflight`, skips the WebFetch domain check and would go in the same object, but nothing in this request calls for it.

Corrected fragments:

```json
{
  "claudeAiImport": { "enabled": true, "exportEnabled": true },
  "workspace": { "organizationInstructions": "Use British spelling." }
}
```